The tres-invoice-bill-matching skill belongs to the TRES Finance plugin for Claude Code. It matches transactions in the TRES ledger to invoices and bills held in an ERP (enterprise resource planning) system, which covers both accounts payable (AP) and accounts receivable (AR). A user can close an open ERP invoice or bill against a blockchain transaction and then, optionally, push the matched entry to the connected ERP. The supported ERPs are Xero, QuickBooks Online and NetSuite.